**Q: Which columns go in the sponsor table of Anthropic's buyer-list skill?**

A: Six columns: Sponsor, Fund Size, Sector Focus, Portfolio Overlap, Recent Activity and Priority. The buyer-list skill, part of the Investment Banking plugin in the GitHub repository anthropics/financial-services, fills in this table for each financial sponsor, meaning each private-equity or financial buyer on the list. Priority is rated A/B/C, the same scale that the skill uses for strategic buyers. The table appears in Step 3 of the workflow, and it is separate from the table used to assess strategic acquirers in Step 2.